# Decision guide: which Claude desktop extension control fits, and who sets it

Desktop extensions are local MCP servers that run in Claude Desktop on members' computers, where they can use local files and tools. Members pick their own extensions unless an administrator steps in. Team and Enterprise organizations can distribute their own extensions, hold members to a list, or switch extensions off. Match the goal to the control:

| Goal | Control | Who acts |
| - | - | - |
| Offer an in-house extension in the Claude Desktop directory | Upload | An Owner, or on Enterprise a custom role with **Libraries** set to **Can manage** |
| Let members install the extensions on an approved list | Allowlist | An Owner, or on Enterprise a custom role with **Owner access**, turns it on |
| Stop extensions from working for the organization's accounts | Block all (Enterprise only, beta, Claude Desktop 4.29.0 or later) | An Owner, or a custom role with **Owner access** |
| Turn off extensions or the directory on a computer, or prevent installs of unsigned extensions there | Device keys | An IT administrator |

**When someone else should maintain the list.** On Enterprise plans, a member whose custom role sets **Libraries** to **Can manage** can edit the allowlist's contents. That member can't change the toggle that turns the allowlist on or off.

**When scope matters.** Block all applies to accounts in the organization, including for extensions on the list. Device keys apply to a computer.

**When one control isn't enough.** The four controls work together, and each has limits. For what runs on a computer, don't depend on the allowlist alone; a device key is what turns extensions off on that machine.